A solo developer runs a birdwatching field-guide bot. One script on her laptop is the only thing that ever changes the bot's saved configuration. The script first reads the configuration to learn its current revision number and then writes the change, and she suspects that the first call is dead weight.

For her setup it is. In Claude Managed Agents (beta), `version` is optional in UpdateAgent:

```
POST /v1/agents/{agent_id}
anthropic-beta: managed-agents-2026-04-01
```

A request to this endpoint that omits `version` updates the agent unconditionally, and the last write wins. The script can drop its preliminary read and call `client.beta.agents.update` (Python or TypeScript) directly.

The cost appears if a second writer joins, because the later update then prevails with no version check. At that point she can send `version` (1 or higher), so that a mismatch returns 409.